**Q: Two tickets today about plugin connectors in Claude Desktop on 3P. One says Claude can't access the server, the other says to open a Code session. Quick fixes?**

Both messages concern a plugin's remote MCP server in Claude Desktop on 3P (third-party), which the app shows as a connector.

- **"Claude can't access `<server-name>`."** Check that the user has signed in to that server. For a server that requires OAuth, each user signs in once for **Code** and once for the rest of the app, from the server's row under **Connectors** on the plugin's page in **Plugins**.
- **"Open a Code session that loads this connector, then try again"** Have the user start a local Code session that loads the plugin. In Code, **Connect** is available only while such a session is running.